A sales manager at a firm that makes water meters has a new hire, Tobias, who has never sold to a public agency. Tobias knows how to describe what he is after, such as towns in one state that want new meters, and he would like to ask for it the way he would ask a colleague.

Civic IQ, a listing in the Claude marketplace, works that way. It is meant for companies that sell to US state and local government, and its listing says it helps them "find and win public-sector work, from inside Claude." The user asks in plain language, and Civic IQ searches its government data. That data includes solicitations, projects discussed in public meetings, and agency contacts.

With a Civic IQ account, which is required, Tobias can type his question as an ordinary sentence in Claude and let Civic IQ run the search.